**Where should I put the Claude API key on my MCP server so that sampling works?**

Nowhere, because the server doesn't need one. When a Model Context Protocol (MCP) server uses sampling, it asks the connected MCP client to call Claude on its behalf, so the server requires no API keys or other credentials for Claude. It also doesn't have to integrate with language models directly, which reduces the server's complexity. The server's part is to build a prompt, send a sampling request and use the text that comes back. A server needs its own API key when you take the other route and give it direct access to Claude.